**Pairing session: two engineers build a Claude batch request in Java**

Ines and Tomas were writing a job that sends recipe translations through the Claude Message Batches API, the asynchronous route for Messages API requests.

"I already have a helper that returns `MessageCreateParams`," Tomas said. "Can I hand that to `.params(...)`?"

"That method on `BatchCreateParams.Request.Builder` accepts only `BatchCreateParams.Request.Params`," Ines said. "Rewrite the helper around `BatchCreateParams.Request.Params.builder()`. You keep `.model()`, `.maxTokens()`, `.addUserMessage()` and `.addTool()`."

She typed the submission and named the layers: the outer builder collects requests, the middle one gives a request its ID, and the inner one holds the message settings.

```java
MessageBatch batch = client.messages().batches().create(BatchCreateParams.builder()
    .addRequest(BatchCreateParams.Request.builder()
        .customId("request-1")
        .params(BatchCreateParams.Request.Params.builder()
            .model("claude-opus-5-6")
            .maxTokens(16000L)
            .addUserMessage("Translate into French: simmer the lentils for twenty minutes")
            .build())
        .build())
    .build());
```

"So `create(...)` gives me a `MessageBatch`," Tomas said. "If autocomplete offers a setting on the builder, is it safe to use?"

"Not always. A batch request can't set `stream`, `speed`, `fallbacks` or `max_tokens: 0`, and that holds even where the Java builder has the method."

Tomas asked about the unit-conversion tool that he wanted to add later. Ines answered that tools work in batches, along with vision, caching and most other Messages API features. "Async tools are the exception," she said. "A batch request can't use the wait tool, and it can't put `status` on a `tool_result`."